**Q: I re-ran `claude plugin install` on a plugin I already have, assuming that's how you get the newest version. Is that right?**

The command for updating is `claude plugin update`. Since Claude Code 2.1.277 (September 18, 2026), running `claude plugin install` on an already-installed plugin says when the marketplace, the place the plugin is installed from, offers a newer version. The message also names the `claude plugin update` command.

So re-running the install does tell you something useful: when a newer version is on offer, Claude Code reports it and points you to the update command.